Two measures show how busy a project was. One tallies messages that users sent in it on the requested day. The other tallies how many sessions (the project chat or one of its threads) issued at least one request to Claude, ignoring failed or cancelled requests unless their list price was above zero, and it can be null on an aggregated row when a distinct count is not computable. Get Project Usage, the beta Claude API endpoint `GET /v1/organizations/analytics/projects` for Claude Enterprise keys with `read:analytics`, returns them as `message_count` and `distinct_session_count`.